A teacher testing a spreadsheet chat notices that answers don't type out gradually. Later she closes the tab after asking for a chart, and the chart never shows up. The assistant-ui × Claude Managed Agents quickstart (anthropics/claude-quickstarts) gives a likely cause for each.

If nothing streams and no error appears, the streaming gate is probably off. Token previews roll out per organization, and without them replies still arrive, whole. If nothing ever arrives, open DevTools, go to Network, and find the `stream` request. It should be a pending `text/event-stream`.

A chart that never renders, with the session stuck idle, likely means the result for the `show_chart` custom tool never went out because the tab was closed. Re-open the chat: the app's controller answers pending custom tools when it attaches.